Drafting a builder brief, the reusable context document taught in Claude Academy's "AI Fluency for builders" course, is done together with AI. The builder opens Claude, or any other AI assistant, and explains that they are a builder who wants a reusable context document for future AI collaboration. They then share the answers from their earlier written self-reflection and ask the assistant to draft a brief that can be pasted into future sessions.